Models API responses on Claude Platform include three items for every available model: `max_input_tokens`, `max_tokens` and a `capabilities` object. An application can read them to discover programmatically which capabilities a given Claude model supports.
The same three items are returned whichever available model is being examined.